# Two Engineers Discuss Switching Caching Off on Purpose

*Setting: the end of a measured latency search, in which speed changes to a Claude API workload are compared on an eval against the baseline (the current setup). A "kept" change is one that did its job when measured.*

**Ines:** The next pass runs our result without caching. Why test something we already kept?

**Tomas:** Every kept change is removed once, and caching gets no exemption. The same holds for the sweep settings: model, effort, thinking and fast mode. If our result differs from the baseline on one of those, it counts as a kept change.

**Ines:** How would we remove a model or an effort setting?

**Tomas:** We set it back to whatever the baseline uses and leave everything else switched on. Then we see how seconds, quality and cost per task move. That movement is the change's *share*.

**Ines:** Suppose nothing moves.

**Tomas:** If taking it away makes no measurable difference to what it targets, it leaves the result. Fewer changes is better.

**Ines:** Then I can sum the shares and check them against the overall gain.

**Tomas:** They needn't match. Changes interact, and each share is measured with that change alone taken out. A mismatch isn't evidence of an error.

**Ines:** Where do the shares appear?

**Tomas:** In the hand-over, under the result they belong to, one for every kept change.

**Ines:** And if the search ends before we remove one of them?

**Tomas:** We show that change's own measured ratio and label it, so nobody reads it as a share. We don't pay for more runs merely to fill in the report.